A Message Batch, the unit of work in Claude's Message Batches API, is made up of Messages API requests that are processed asynchronously and independently of one another. The Messages API is where batch processing is offered, and it is available there with all models. Managed Agents is listed as not available for batch processing, so a batch cannot carry Managed Agents work. Developers who want batching write each task as a Messages request and submit the requests to `/v1/messages/batches`.